**Planning a change ticket for a rail-timetable agent**

A transit planner wants its agent to open timetable files and hand back revised ones. Its self-hosted Claude Managed Agents sandboxes run on Kubernetes, and the file store for the preview Files API is already set. The operator needs the remaining work as a ticket.

On Kubernetes, copying files in and out of sandboxes is turned on separately. One prerequisite comes first: build every sandbox image, including the team's own, with the scripts and `ant` version in the release's archive. With an earlier image, new sandbox pods can't run any session.

Four steps follow, in the top directory of the archive for the running release:

1. Set `$REGISTRY`, `$TAG` and `$PLATFORM` as for the other images.
2. Build and push the `cma-filesync` image.
3. Edit each environment's sandbox values file to turn on copying.
4. Upgrade the sandbox chart for each environment.